Which layer is outermost when a client logs all of its Claude calls and one call is also timed? In every Anthropic SDK other than the C# SDK, the client's logger is. An interceptor attached to a single request, called per-request middleware, goes after the middleware registered on the client. The run order is then logging "before", timing "before", timing "after", logging "after". The C# SDK is the exception, because there you supply a complete new handler list for that request and its order decides.